**`speed` settings for a standard-speed fallback, by method**

The `speed` setting that sends a refused Claude fast mode request to a fallback model at standard speed differs across the three ways of falling back.

| Method | Setting |
| --- | --- |
| Server-side fallback | `speed: "standard"` on the fallback entry, or `null` with the `server-side-fallback-2026-07-01` beta |
| Client-side fallback (SDK middleware) | `speed: null` on the entry, not `"standard"` |
| Retry code you write | Delete `speed` from the request |

An entry here is one item in the list of fallback models.